The `mcp_server_url` value on an MCP vault credential is what Claude Managed Agents (beta) compares against the server an agent is connecting to. When a credential in one of the session's vaults carries that server's URL, its token is injected automatically. With no matching credential, the connection attempt still goes ahead, but unauthenticated, and it errors if the server requires authentication.